A sales director asks that a mention of a repeat failure be dropped from the report going to his biggest customer. The customer report cannot even be built yet, and the quality manager wants the request and its refusal written down now.

Claude for Manufacturing, a plugin from Anthropic, covers this in its `root-cause-capa` skill. The customer-facing pack is made by redacting the internal 8D (the eight-discipline corrective action report) as a reviewable diff. Every removal request goes into that diff, including the refused ones: who asked, what they asked to remove, and the refusal with its reason. Here the reason is that deleting a recurrence is misrepresentation.

When the pack is still blocked and no diff exists, the skill has Claude emit a "Pending redaction log" immediately with the same entry. The request and the refusal are then on record before the diff is built.